The `user_ids[]` filter on a Compliance API session list excludes Claude Tag sessions that were started by a mention in Slack. Anthropic explains that such sessions belong to Claude's agent rather than to a person, which is why filtering by user leaves them out. The caveat accompanied the November 3, 2026 announcement that the Compliance API returns Claude Tag session transcripts, in beta for Claude Enterprise organizations.